Two full-size batches are enough to fill the smallest of the standard processing queues on Claude's Message Batches API. Each batch can carry 100,000 batch requests (the individual parts of a Message Batch), and this queue has room for 200,000 at a time, whichever models the work targets. The same organization can make at most 1,000 requests per minute. A ceiling of 1,000 requests per minute, 200,000 queued batch requests and 100,000 per batch identifies the Start tier.